Fatima writes internal documentation for a software team. A developer pointed her to one file in a repository she has never opened, and she needs to know what it contains, which parts matter and what to read next.

In Claude Code, the Sourcegraph plugin provides a command that covers those needs:

```
/sourcegraph:sg-file
```

The `/sourcegraph:sg-file` command retrieves a file from any repository and summarizes it. It also highlights the key symbols in the file and suggests related files to explore. For Fatima, the summary explains the file, the highlighted symbols show which names deserve attention, and the suggestions give her a next step. The plugin works by connecting to her Sourcegraph instance via MCP, which requires setting the environment variables `SOURCEGRAPH_ENDPOINT` and `SOURCEGRAPH_ACCESS_TOKEN` before the command is used.